**Developer mode as the requirement for connecting maker hardware to Claude**

Makers and developers who want a Bluetooth LE device to communicate with Claude for macOS or Windows must first put the app in developer mode, using **Help → Troubleshooting → Enable Developer Mode**. Outside that mode the interface isn't available. It is aimed at that audience and does not have the status of an officially supported product feature. The interface in question is the Hardware Buddy BLE API, documented in REFERENCE.md of anthropics/claude-desktop-buddy.